**Questions and answers: who controls the age that the Claude mobile app sees?**

*Why does Claude receive age information from an app store at all?*
New laws in certain US states oblige app stores to verify how old their users are and to share the result with app developers. Claude uses what the app store shares to enforce its minimum age requirement, which is 18.

*Does this verification requirement start in every state at the same time?*
No. It applies in certain US states, and its rollout is happening in stages across different states.

*Can Anthropic look up my app store account and fix a wrong age?*
It cannot. App store account information is outside Anthropic's reach: the company neither has access to it nor can change it. An age that the store reports for the Claude mobile app therefore cannot be corrected on Anthropic's side.

*I never entered my own age. Who did?*
Check whether your Google account or Apple Account is part of a family group, a shared arrangement such as Google Family Link or Apple Family Sharing. In that case, a parent or guardian may have chosen the age when the account was first created.

*What should I do if a parent or guardian set it?*
You may need to work with that person to review the account information, and to update it if it is wrong. The change concerns your Google account or Apple Account, not anything that Anthropic holds.